Clean logs are what a newsroom headline tool's developer points to after splitting publishers into two groups: no failures from either side. She takes that as proof that each side keeps data the way it should.

A wrong retention setting doesn't return an error, so the logs can't show it. For workspaces that separate zero data retention (ZDR) traffic on the Claude API, someone has to look. An organization admin opens the Data retention page in the Claude Console at platform.claude.com/data-controls/retention. If a dropdown menu appears at the top, the admin selects each workspace there.

The workspace for publishers who aren't eligible should have standard (30-day) data retention. The workspace for eligible publishers should not. If the eligible workspace shows standard retention, the company contacts its Anthropic account team. Claude Platform on AWS and Claude Models on Google Cloud (Anthropic managed) use the same check.